`MessageParam.new` takes keyword arguments only in v2 of the Claude API Ruby SDK (API version `2026-10-21`), so a hash has to be expanded with `**`. The call returns an instance of the class for the given role. It raises an `ArgumentError` if `role:` is absent or is not one of the three roles (user, assistant, system). The role's class can also be built directly, with no `role:`.

```ruby
Anthropic::MessageParam.new(role: :user, content: "Hello, Claude")
Anthropic::MessageParam.new(**hash)
Anthropic::UserMessageParam.new(content: "Hello, Claude")
```